**Reopening an older Cowork task**

A property manager needs to continue a rent-roll cleanup that Claude worked on months ago. His keyword lookup returns nothing, so he begins retyping the whole brief from memory.

He doesn't need to start over. In the unified Claude experience, where chat and Claude Cowork share one conversation, search leaves out older Cowork tasks, but they can still be found by name. He opens **Recents** at claude.ai/chats, which lists chats and Cowork tasks together, and looks for the task's name. If his account has the new look, he finds it in **Library**. Cowork tasks open as they did before, so he can continue the work.

One exception applies on Enterprise plans: tasks that ran on his computer open read-only if an admin turns the **Cowork** setting off for his role or organization.